Fixed-price quotes are how a small agency sells its ad-copy generator, built on `claude-sonnet-5-6`. When a request is refused and a different model writes the copy, the agency's owner wants to have known that model's rate before signing the client.

Server-side fallback, the Claude API beta feature (header `server-side-fallback-2026-07-01`) that retries a refused request on another model, bills each attempt at the prices of the model that ran it. The cost therefore depends on which models can be called. Naming the models in a list in the `fallbacks` field settles that ahead of time: the list tells you in advance which prices can apply, so the owner can quote against those rates. The trade-off is upkeep. Once you name the models, keeping the list current is your job.